**Is there any way to use Claude with Epiq Discover? Our team works in it every day and I can't tell whether an integration exists.**

Yes. The Claude marketplace has a listing named Epiq Discover, at claude.com/marketplace/plugins/epiq-discover. It describes itself as "Tools for the Epiq Discover eDiscovery platform" and offers an "Add to Claude" option. The tools cover platform work such as listing projects, browsing Data Hub files, running ad-hoc and saved searches, retrieving documents, generating reports and creating Bates-numbered productions. Each call is made as the authenticated user, so the results that come back are scoped to that person's permissions.